**Q: How do I mark an Asana task as done through the API without wiping its other fields? Also, what happens when I delete a task?**

Send an update to `PUT /tasks/{task_gid}` with this body:

```json
{"data":{"completed":true}}
```

The asana-api skill's endpoint reference in anthropics/claude-tag-plugins says this Asana REST API endpoint handles both updating and completing a task, and that it replaces only the fields you send. A request containing just `completed` therefore leaves the task's name, notes and other fields as they were. As for deletion, `DELETE /tasks/{task_gid}` moves the task to the trash.